**The EFS roles list `arn:aws:iam::804820989669:root` as principal. Doesn't that let anything in that account assume them?**

No, the conditions cut it down. In the Enterprise Frontier Safeguards (EFS) CloudFormation template, the ingest, read, maintenance, media-erasure and verify roles name AWS account 804820989669 as principal, then require all of the following for `sts:AssumeRole`:

- `aws:PrincipalArn` matches `arn:aws:iam::804820989669:role/anthropic-storage-broker-*`.
- `aws:PrincipalOrgID` equals Anthropic's AWS organization ID.
- `sts:ExternalId` equals the value built from the stack's parameters.
- `sts:SourceIdentity` is one that the role allows, such as `anthropic-efs-read` for the read role.

A caller therefore has to be an `anthropic-storage-broker-*` role in that account and organization, and must also present the correct external ID and source identity. The review copy of the template shows `o-xxxxxxxxxx` as a stand-in for the organization ID, so it should not be deployed.